About 100 tokens per skill until triggered is the context cost that Anthropic gives for on-demand procedural knowledge and scripts, the option it calls Agent Skills. The catch is that triggering relies on a well-written description. A varying context cost belongs to a different option in the same Anthropic comparison, one that loads when the agent calls it and connects the agent to external tools and data. That option is MCP servers, which supply access but leave the know-how to come from elsewhere.